**What are the exact steps to load skills from a folder listed in `.claude/settings.local.json`?**

You need Claude Code v2.1.349 or later, a folder outside your other working directories, and a Git project that has never tracked that file. Otherwise, use `--add-dir`. The steps load commands and subagents too.

1. Add the folder under `permissions.additionalDirectories` in the project's `.claude/settings.local.json`. Skip this if you already saved it in this project by choosing **Yes, and remember this directory** in `/add-dir`.

```json
{
  "permissions": {
    "additionalDirectories": ["/path/to/shared-skills"]
  }
}
```

2. Launch Claude Code inside the listed folder, accepting the trust dialog if one shows.
3. Launch Claude Code in your project. Should the trust dialog appear there, accept it and then restart Claude Code.